An office manager wants to be interrupted when a box is sitting at the front door, but not every time one leaves a warehouse. Her developer can copy the approach of the Package Tracking Watcher in the Claude Agent SDK email agent demo. This TypeScript listener runs on incoming email, derives a `status` from the subject and a `carrier` from the sender, and sets the notification priority from the status:

```typescript
const emoji = status === "delivered" ? "📦✅" : "📦";

await context.notify(
  `${emoji} Package ${status}${carrier ? ` via ${carrier}` : ""}: ${email.subject}`,
  {
    priority: status === "delivered" ? "high" : "normal"
  }
);
```

Only the `delivered` status produces a `high` priority; every other status, including "out for delivery" and "shipped", is sent as `normal`. The message states the status, adds "via" and the carrier name when the carrier is known, and ends with the email subject.